**Always allow and tool approvals for custom connectors**

**Always allow** is an option a Claude user can click when dealing with tool approvals, and it should be used only for trusted servers. It's one of several precautions for using a custom connector, meaning a remote MCP server added to Claude by URL. The user should also review each tool approval request carefully and monitor Claude's actions for unintended effects, because the server's tools can create, modify, or delete data.